**Custom connector never sends `idp_hint`**

*I connected my test server in Claude and expected the request to include the hint parameter. How do I exercise that code path?*

You add the parameter yourself. To test sign-up from a connector (beta), sign in to Claude as your test account, add the test server as a custom connector, and connect it. When the browser lands on your authorization endpoint, append `&idp_hint=claude` to the URL and load it again:

```text
https://auth.example.com/authorize?response_type=code&client_id=CLAUDE_CLIENT_ID&...&idp_hint=claude
```

The parameter is what **Continue with Claude** adds to Claude's request, and `CLAUDE_CLIENT_ID` is the client ID that your server uses for Claude. An endpoint that redirects at once hides its URL, so copy it from the browser's network panel.